Experienced knitters using a pattern helper on Claude Sonnet 5 ask how to adjust a sleeve and receive a primer on what gauge means. The developer's fix so far is a growing list: never define terms, don't recap basics, avoid background.

Added instructions are the right tool for a specific kind of verbosity like over-explaining, but their form matters. With Claude Sonnet 5, positive examples that show the appropriate level of concision tend to be more effective than negative examples or instructions about what not to do.

The developer can replace the list with a model answer in the Claude API prompt:

```text
Answer at this level of detail.
Q: My sleeve is too wide at the cuff. What do I change?
A: Cast on fewer stitches, then space the increases closer together to reach the same upper-arm count.
```